**The Human Resources plugin is optional for a new-role intake**

The Human Resources plugin for Claude Cowork supplies `/recruiting-pipeline` and other recruiting skills as a starting point, but the new-role intake doesn't depend on it. If an admin manages plugins and this one isn't available yet, the plugin step can be skipped. A prompt asking Cowork to walk through the intake and write the role spec works without the plugin.